A Code turn that paused for five minutes, offered Continue, and ended when nobody picked it was the sign of a missing safety check result on a Gateway connection. This behavior arrived in third-party (3P) deployments with Claude Desktop v6.28899.2 (2026-11-19), a breaking change that moved the check for Auto mode, Code's default, to the gateway's provider. Besides checking the gateway itself, an administrator could set the key `inferenceGatewayAutoModeServerChecks` to `false`.